The three-axis assertion scheme (`presence`, `temporality`, `experiencer`) of the clinical-note-extract skill, in Anthropic's anthropics/healthcare repository, is the ConText orthogonal-axes model of Harkema, Dowling, Thornblade and Chapman (J Biomed Inform. 2009;42(5):839-51). The skill follows that model as operationalized in the ShARe/SHARPn schema (Mowery et al., CLEF 2014; Elhadad et al., SemEval-2015 Task 14). For benchmark compatibility it adds a deterministic projection to the i2b2 2010 assertion classes (Uzuner, South, Shen and DuVall, JAMIA. 2011;18(5):552-6).